Who looks at a case after automated safety monitoring flags Claude traffic? On Anthropic managed, the default, the reviewer of these Safety Cases is either the customer's team or a small, specialized group at Anthropic, and the selection falls under Enterprise Data Controls. One option removes the choice, because there Anthropic Human Review is always off and people at the customer's organization do the reviewing. That option is Enterprise Frontier Safeguards (EFS), Anthropic's Zero Data Retention beta for eligible organizations.